`"drop_block"` mode and `"error"` mode of `prefix_mismatch_behavior` handle per-model prompts or tool sets differently on the Claude API. In `"drop_block"` mode, only the other model's thinking blocks are dropped. In `"error"` mode, as observed on 2026-12-16, moving a conversation from Claude Sonnet 5.5 to Claude Opus 5.5 returned a 400 at the switch. Going from Claude Opus 5.5 to Claude Sonnet 5.5 and back returned a 400 at the return. The block that failed belonged to Claude Sonnet 5.5 in both routes.